**Will an ELA plan from `k12-lesson-plan-creation` warn me about where students are likely to go wrong?**

It will, in the section called "Vocabulary & anticipated challenges." Anthropic's skill lists 3 misconceptions there, each specific to the lesson's text and task and drawn from the Learning Commons Knowledge Graph or from training knowledge. Every misconception follows the same three-part format: *What students do* / *Why it happens* / *Teacher move*. The entry describes the behavior, gives its cause and supplies a response for the teacher. The same part of the English language arts plan also gives 2–3 Tier 2 target vocabulary words with definitions and text context.